**What has to exist before a Claude API call from C# is traced**

Ahead of the earliest request worth tracing, a C# program needs an object that listens for the Anthropic SDK's OpenTelemetry spans and passes them to an exporter. The listening part is the source pattern `com.anthropic.sdk.csharp*`. The exporter can be the console one, which writes out every span. That object is the tracer provider, made from `Sdk.CreateTracerProviderBuilder()`, finished with `Build()` and kept in a `using var` declaration.

```csharp
using var tracerProvider = Sdk.CreateTracerProviderBuilder()
    .AddSource("com.anthropic.sdk.csharp*")
    .AddConsoleExporter()
    .Build();

AnthropicClient client = new();
var message = await client.Messages.Create(parameters);
```